# Triage note: matching four kinds of Claude Code message to the thing that needs attention

Some Claude Code errors point at something beyond the prompt you just typed: a product migration, a tool's approval requirement, a mount, or a sign-in. Identifying which one is involved tells you where to look.

**A product migration.** Three messages relate to standalone Claude Design being migrated to Claude: `has closed, so this server no longer works`, `This design system moved to Claude`, and `This design system is moving to Claude`. For any of them, read [Migrate from standalone Claude Design to Claude](https://support.claude.com/en/articles/17440474-migrate-from-standalone-claude-design-to-claude).

**An approval that a hook can't request.** A Claude Code hook can call a tool on an MCP (Model Context Protocol) server. If that tool needs a human to approve it, you see `MCP tool "<tool>" on server "<server>" needs a person's approval, which a hook's call can't ask for`. Don't read this as a decision from the hook, because it returned no verdict at all. The message itself contains the fix to follow.

**A mount on your filesystem.** A worktree is a separate working copy of a repository. When Claude Code says that something `is mounted in the worktree`, or uses the phrase `has something mounted at`, a disk or folder is mounted inside that worktree. Unmount it and make the attempt again.

**The sign-in behind a session.** The text `This session was started with <sign-in>, and this run would send its history using` names the sign-in that originally started the session. The Claude Code flag to look up for this message is `--allow-account-switch`.